**A teammate says `max` effort on Claude Opus 4.8 always beats the lower levels because it's the top setting. Does more effort always mean better answers?**

Not always. Effort is the parameter that trades Claude's intelligence against token spend, and on Claude Opus 4.8 the `max` level can deliver performance gains in some use cases. It comes with two cautions. The extra tokens might bring diminishing returns, and `max` can sometimes be prone to overthinking. Treat it as something to test on intelligence-demanding tasks rather than a universal default. For most coding and agentic work, `xhigh` is the best setting, so compare `max` against it on your hardest tasks before committing.